**`chunk_by_section` in Python**

`chunk_by_section` is a short Python function that performs structure-based chunking, which means splitting a document along its own organization, on markdown text. It uses the `re` module and the pattern `r'\n## '` to divide the document at section headers, returning the resulting pieces for a RAG (Retrieval Augmented Generation) pipeline with Claude on Google Cloud's Vertex AI. The function suits markdown documents whose structure is guaranteed.

```python
import re

def chunk_by_section(document_text):
    pattern = r'\n## '
    return re.split(pattern, document_text)
```